**How to fetch a memory store from the Claude API with curl**

A memory store holds memories for agents in Claude Managed Agents. These steps retrieve one through the Claude API's beta endpoint, `GET /v1/memory_stores/{memory_store_id}`, calling `api.anthropic.com` directly.

1. Put the store's ID in the shell variable `MEMORY_STORE_ID`. The ID is a string that starts with `memstore_`, and it fills `memory_store_id`, the endpoint's only path parameter.
2. Put your API key in `ANTHROPIC_API_KEY`. The request sends it as a bearer token in the `Authorization` header.
3. Send the request with the two headers that Anthropic's sample calls use: `anthropic-version: 2026-10-21` and the beta header `anthropic-beta: agent-memory-2026-07-22`.

```bash
curl https://api.anthropic.com/v1/memory_stores/$MEMORY_STORE_ID \
    -H 'anthropic-version: 2026-10-21' \
    -H 'anthropic-beta: agent-memory-2026-07-22' \
    -H "Authorization: Bearer $ANTHROPIC_API_KEY"
```

4. Read the result. Anthropic's sample 200 response, with placeholder values, looks like this:

```json
{
  "id": "id",
  "archived_at": "2019-12-27T18:11:19.117Z",
  "created_at": "2019-12-27T18:11:19.117Z",
  "description": "description",
  "metadata": {
    "foo": "string"
  },
  "name": "name",
  "type": "memory_store",
  "updated_at": "2019-12-27T18:11:19.117Z"
}
```

Eight fields appear in that sample. Three of them are timestamps: `archived_at`, `created_at` and `updated_at`. The fields `id`, `name` and `description` identify and describe the store, `metadata` is an object with string values, and `type` reads `"memory_store"`.